`MERCHANT_REQUIRE_HOST_APPROVAL` controls how a staged change gets applied in the ACME Travel merchant portal of anthropics/commerce-agents. By default the button on the preview card applies the change, so typing an approval in chat applies nothing until the change is approved on its card. This setting lets an approval given in chat apply it:

```bash
MERCHANT_REQUIRE_HOST_APPROVAL=0
```